**Q: The Claude Console won't let me pick the Enterprise Frontier Safeguards card. Should I create the workspace anyway and sort it out later? We're on Claude Models on Google Cloud (Anthropic managed).**

It depends on whether your organization has a Legacy Zero Data Retention (ZDR) arrangement. With Legacy ZDR, stop and leave the workspace uncreated if the **Enterprise Frontier Safeguards** card isn't selectable during creation, since the card can't be chosen for an existing workspace on **Legacy ZDR**. Without it, you can create the workspace and try the card on the Data retention page. If you're blocked in either spot, verify that your bucket passed **Test setup**. A passing test together with an unavailable card means you should contact your Anthropic account team. Enterprise Frontier Safeguards is in beta.